Tomás has written JavaScript for years and dabbled in Python once. He has a free weekend and wants to learn to run Claude on AWS, but he remembers an earlier class where he discovered halfway through that he lacked an account he needed. This time he wants to check first.

The Claude Academy course "Claude with Amazon Bedrock" lists three things to have before starting:

- Proficiency in Python programming
- Basic knowledge of handling JSON data
- An AWS account with Bedrock access

Tomás handles JSON every day, so the second item is covered. The Python requirement is proficiency, which is more than his brief exposure, so he should strengthen that first. He should also confirm that his AWS account has Bedrock access, since the prerequisite is not just any AWS account.